**Reply to a colleague: "Can we just switch our organization over to Google Cloud billing?"**

Hi Devika,

There is no switch. An existing Anthropic organization can't be converted into one for Claude Models on Google Cloud (Anthropic managed), the offering in which Anthropic runs the Claude API and we reach it through our Google Cloud project. That holds for ours too, which we use with the Claude API directly. What we plan is a cutover to a new organization.

The order looks like this. We create the new organization before anything else. Next we rebuild access and configuration, because API keys, workspaces, and Claude Console settings don't transfer. Workspaces have to be recreated, and instead of issuing API keys we grant IAM roles on the Google Cloud project. A zero data retention (ZDR) arrangement on an old organization isn't inherited either; anyone who wants one on the new organization asks the Anthropic account representative.

Then comes stored material. Files, skills, batches, and Claude Managed Agents resources remain in the organization where they live today, so we need a plan for whatever our code depends on. After that we update the integration, check that the features we use are supported, and start shifting traffic.

You asked whether this has to happen in one weekend. It doesn't. The two organizations are independent and can both serve requests at once, so we can move one workload at a time. The old one goes on being billed as it is now. Before production traffic moves, I'll check the rate limits for Claude Models on Google Cloud (Anthropic managed).

Best,
Aron